**Q: I assumed Anthropic adds a surcharge when the Claude API reroutes a refused request to a different model. How big is that fee?**

There is no such fee. Server-side fallback, the beta feature that retries a refused request on another model, adds no charge of its own.

What you pay for are the attempts, where an attempt is one model's run at your request. Every billed attempt is priced at the rates of whichever model ran it. Suppose `claude-fable-5` declines partway through its output and a second model then answers. The declined attempt is charged at `claude-fable-5` prices, and the answering attempt is charged at the second model's prices. For a cost estimate, look at the model prices for each model that could run.